In the Verification Portal, a company applying to be an Enterprise Frontier Safeguards (EFS) platform on Amazon Bedrock works through three steps. It signs in to the Anthropic organization that will hold its user profiles, which identify its end customers to Anthropic. It links its AWS account and applies to be a platform. It accepts the EFS terms for customer use. After the AWS account is linked to an Anthropic organization there, the company can't unlink it itself.